Henrik administers a FreeBSD server at home and wants a coding assistant in its terminal. He remembers trying Claude Code on it earlier: a download went through, but the program refused to run. Trying again now, he is told that his platform isn't supported, and he suspects that he broke something.

Nothing is broken on his side. On FreeBSD, the Claude Code installer reports the platform as unsupported, because Claude Code publishes prebuilt binaries, its ready-made executables, only for eight macOS, Linux and Windows platforms. His earlier experience matches the behavior of older versions: before v2.1.205, the installer treated FreeBSD as Linux and downloaded a binary that couldn't run.

To use Claude Code, Henrik needs a machine on a published platform, such as `linux-x64`, `darwin-arm64` or `win32-x64`.